Once per PR, Every push, and Manual are the shortened labels an admin sees in the **Code review** column of the **Repositories** table on the Claude Ship page. They report when Claude Code Review runs for each repository. To switch a repository from one to another, an Owner or Claude Ship admin clicks **Edit** on its row and picks a different option, which is saved on selection, under **Review runs**.